**Q: Ratehub Mortgage plugin, Claude marketplace: which tools does it expose?**

Four tools are listed for Ratehub Mortgage, the plugin that compares Canadian mortgage rates in Claude:

- `get_heloc_rates`
- `get_purchase_rates`
- `get_refinance_rates`
- `get_renewal_rates`

Three of those names line up with the audiences that the listing describes, which are first-time home buyers, people refinancing and people renewing their mortgage. The remaining tool, `get_heloc_rates`, is named for HELOC rates (home equity line of credit). All four names begin with `get_` and end in `_rates`.